**We run Claude Code through Microsoft Foundry, so the prompt cache is always on Azure, correct?**

Not necessarily. Claude Code's prompt cache sits server-side in the infrastructure that serves the model, and on Microsoft Foundry that is decided by the hosting option of your deployment. A Hosted on Azure deployment is served on Azure infrastructure, so the cache is there. A Hosted on Anthropic deployment is served on Anthropic's infrastructure, which is where its cache lives. Check which of the two options your deployment uses to know the answer. In both cases, cache entries expire after a period of inactivity.